"How do I make this credential belong to the clinic's bot instead of to me?" asks a developer building an appointment-reminder writer for a veterinary practice. She is about to create a secret for calling Claude and wants to control whose identity it carries.

In the Claude Console, the **Linked account** setting answers that question. Its value at creation determines the type of Developer API key:

- Choosing yourself produces a personal key.
- Choosing a service account produces a service account key.
- **Not linked** produces a workspace key, which is a legacy type.

For the reminder bot, the service account choice gives the result she wants. Only organization admins can create service account keys, so she asks an admin if she isn't one. Picking **Not linked** wouldn't be the right substitute, because new integrations should use a personal or service account key.